**What do I need before I can list my organization's members from the `ant` CLI? I already have a normal login.**

Listing members is one of the organization commands for Anthropic's Admin API:

```bash
ant organization:users list
```

Managing your organization this way requires the latest version of `ant`, so update first. Then sign in with the `org:admin` scope, for example with `ant auth login --profile admin --admin`. That scope is available only if you hold the admin role.

The reach of the two sign-ins differs. Your normal login works inside a single workspace, while an admin sign-in can make changes across the whole organization.